Two colleagues share a concert program-notes writer on the Claude API. One wants a single link about speed. The other wants an overnight hunt for improvements with no interruptions. Both fear a tool that forces one long procedure on everybody.

`/claude-api latency-optimize` serves both. The user decides which changes to look at, how deep to go, how often to check in, what form the answer takes and when to stop. One question answered, one idea tried, a list of options, a link or an unattended search are all intended uses.

Only six ground rules are fixed, because they protect the result: evidence before calling a win, comparison within one run, honest "can't tell" findings, permission for edits, spending and commits, freshly fetched facts, and reporting seconds, quality and cost together. They hold however each colleague chooses to work.